**`thinking.type` set to `enabled` alongside a prefill**

`thinking.type` with the value `enabled` requests extended thinking in the Claude Messages API. On Claude 4.5 and earlier models, the setting has no effect when the request also contains a prefill, meaning a developer-written `assistant` message in the last position of `messages`. The prefill triggers no error in this combination. The API handles the request as though thinking were off, and the response's content arrives without a `thinking` block.